**Q: Our serializer sometimes emits `{}` for a browser tool member and sometimes skips the key. Does `{}` mean "off"?**

No. In the `configs` of a Claude Messages API client toolset (`browser_toolset_20260801` or `computer_toolset_20260801`, each one entry that declares several member tools), skipping a member, writing `{}`, and spelling out its default value all do the same thing: the member keeps its defaults.

Turning a member off takes an explicit setting:

```json
{
  "type": "browser_toolset_20260801",
  "configs": { "javascript_exec": { "enabled": false } }
}
```

The disabled member is then taken out of the tools Claude receives. Keep a guard in your tool loop anyway. Should Claude name that member in a call, answer with an error `tool_result`. At least one member must stay enabled, or the API rejects the `configs`.